Create first, get approval second, attach last: that order is the way forward for an organization without Legacy Zero Data Retention (ZDR) whose Anthropic approval names only certain workspaces. A new workspace falls outside such an approval, so creating it with your Amazon S3 bucket already attached can fail and leave no workspace. The account team arranges approval. Organizations that do have Legacy ZDR go straight to their Anthropic account team. In the Claude Admin API, for the Enterprise Frontier Safeguards beta, this failure is `grant_required`.